A failed sign-in request, meaning your server's request to `auth.claude.com` asking who the person is, has two recovery paths in sign-up from a connector, which is part of the signing in with Claude beta on Claude Platform.

| Failure | What the person sees |
| --- | --- |
| `access_denied` | Your login page, with a way to cancel |
| Any other reason | An offer to try again |

On both paths, keep the authorization request that Claude sent you.